At 5:45 a shift lead finds that the site dashboard still shows yesterday. He needs to know whether today's numbers exist anywhere and why the page didn't change.

When the `morning-plant-pulse` skill in Claude for Manufacturing cannot publish, it has a fallback. The full page is saved as a file:

```
pulse-output/operations-<site>-<day>.html
```

The run's last line gives the page's placement and states plainly, *"The dashboard was not updated: [reason]."* The shift lead can open the file for today's report and read the reason the dashboard stayed as it was.

The full page goes into the reply itself in only one case, which is when no file can be written. Otherwise the reply stays a summary and names the saved path.